# A pairing session on Claude tool use in Java

Priya and Tomas are adding a parcel lookup to an application built on the Anthropic Java SDK.

**Tomas:** How does the model learn that our lookup exists?

**Priya:** Through a JSON schema. With tool use, we define a schema for each external tool or function, and the model relies on those schemas to work out when a tool applies and how to use it. Where a call is appropriate, it can output instructions with parameters in place of plain text.

**Tomas:** So I write the schema by hand?

**Priya:** You don't have to. The SDK derives a tool automatically from the structure of a Java class. Here is ours, nested inside the service class:

```java
@JsonClassDescription("Look up the status of a parcel")
static class TrackParcel {

    @JsonPropertyDescription("The tracking number printed on the label")
    public String trackingNumber;
}
```

The class name, converted to snake case, becomes the tool name, which gives `track_parcel`. The fields define the parameters, so this tool has one.

**Tomas:** Can I drop the `static` keyword?

**Priya:** No. A tool class must be top-level or a `static` nested class. The SDK deserializes tool inputs into instances of our class with the Jackson Databind library, `com.fasterxml.jackson.databind`, and that library cannot instantiate a non-static inner class. Moving `TrackParcel` out to be a top-level class would also satisfy the rule.

**Tomas:** What if we need the JSON that comes back to match our schema?

**Priya:** Tool use has a "strict" mode for that. It makes the model's JSON output follow the JSON schema we provide in the input parameters.